Claude works with charts, graphs and entire slide decks, and it can answer fairly detailed questions about them. The Claude Cookbook recipe "Working with charts, graphs, and slide decks" (March 3, 2024), whose code calls `claude-sonnet-5-5` through the Claude API, demonstrates this on a PDF page from Carvana's 2021 annual report. Claude read 2020 revenue off a graph as $5,587 million, subtracted 4 markets in 2014 from 311 in 2021 to get 307 added markets, and divided 2016 revenue by retail units sold. The recipe warns that the arithmetic in such answers is occasionally wrong.